Header values that reach the `anthropic` Python SDK as raw byte strings stop working at version 1.x: the SDK raises on them. Anyone upgrading from 0.x should look through their custom headers, such as those in `default_headers` and `extra_headers`, for values of type `bytes` and convert each one.

```python
job_label = b"nightly"
client.with_options(default_headers={"X-Job": job_label.decode()})
```

The conversion is a call to `.decode()` on the value.